**Could someone paste a curl command for inviting a user to an organization?**

This one calls the Claude API's Create Invite endpoint (`POST /v1/organizations/invites`, beta organization API):

```bash
curl https://api.anthropic.com/v1/organizations/invites \
    -H 'Content-Type: application/json' \
    -H 'anthropic-version: 2026-10-21' \
    -H "Authorization: Bearer $ANTHROPIC_API_KEY" \
    -d '{
          "email": "user@example.com",
          "role": "user"
        }'
```

The key is read from the `ANTHROPIC_API_KEY` environment variable and sent as a bearer token, and the `anthropic-version` header is optional. Replace the email with your invitee's address. The `user` role is accepted by Console, API and Claude Enterprise organizations. A successful call returns a 200 response with the invite object. On plans with a finite pool of purchased seats, the invite consumes a seat and fails with a 400 error if none is free.